Files pile up in a shared folder: an agricultural co-op's script saves each download of its Claude security control results, and names it by the laptop's clock and a hand-typed organization label. Some labels turn out to be wrong.

The Compliance API's Security posture response already identifies itself through five top-level fields:

- `type` is always `security_posture`.
- `organization_id` is the organization's UUID.
- `evaluated_at` is the time, in RFC 3339 UTC, at which every control was evaluated.
- `comments_status` tells whether attestation comments were read.
- `controls` is an array of control objects and is never empty.

```json
{
  "type": "security_posture",
  "organization_id": "91012d09-e48b-438e-a489-1bebfd8fa6f9",
  "evaluated_at": "2027-02-09T09:00:02.417305Z",
  "comments_status": "not_enabled"
}
```

The excerpt omits `controls`. The script can name each file from `organization_id` and `evaluated_at`, and that one timestamp applies to all the controls in the file.